No errors appear in the logs of a warehouse inventory assistant, yet it never comments on the shelf photos that its camera tool returns. The tool is connected through MCP (Model Context Protocol), and the model runs as a Claude Opus 5.5 deployment hosted on Azure.

The hosting option explains the gap. In Claude in Microsoft Foundry, deployments hosted on Azure replace images from MCP tools with text, and they do so silently. This differs from features such as code execution, which fail on Azure hosting with `400 Bad Request`, so error monitoring will not catch it.

Claude Opus 5.5 is offered under both hosting options. The developer can create a second deployment, selecting the **Model version** labeled Hosted on Anthropic, pass that deployment's name in `model`, and delete the old one once traffic has moved.